**Decision guide: choosing a key and a place to configure it in Claude Code**

**You want a bare letter, digit or Space as a shortcut.** Consider where the binding is active. In a text field inside a dialog or panel, such as the `Other` answer to one of Claude's questions, the character remains typeable: a printable key without Ctrl, Alt or Cmd goes to the focused field and skips binding lookup. The main prompt works the other way. Claude Code tests every key against active contexts such as `Chat` first and types it only when no binding takes it.

**You want Ctrl+B, Ctrl+A or Ctrl+Z.** Check your environment, since these may conflict. Ctrl+B is the tmux prefix and has to be pressed twice to be sent through. Ctrl+A is the prefix of GNU screen. Ctrl+Z is Unix process suspend (SIGTSTP).

**You use vim mode and want `jj` to act as Escape.** Skip `~/.claude/keybindings.json`, which cannot remap vim keys. Use the `vimInsertModeRemaps` setting, which maps two-key INSERT-mode sequences of this kind.

**You use vim mode and want to cancel Claude's question in one press.** Here the keybindings file is the right place. Bind a key pressed with Ctrl or Alt to `select:cancel` in the `Select` context. From the `Other` row of a question where one option is selected, that key closes the question in either INSERT or NORMAL mode.

**The question allows several selections, or screen reader mode is on.** The `select:cancel` key does not cancel in these cases, so press Escape.